**"We never wrote a comment here"**

A member is sure that an attestation was saved with no comment, yet claude.ai warns that one may exist. The two things are compatible, since this warning goes on all attestations whether or not they carry a comment. Switching to a member with a different role is not decisive, as the warning is independent of role and can reach an Owner. Its text on the Security posture page is "This attestation may have a comment that couldn't be loaded."